**Keeping a test environment from using up shared capacity**

Priya runs the platform team at a logistics startup. Her staging environment lives in its own workspace, and load tests there sometimes crowd out production traffic. So far she has asked engineers in chat to "go easy."

The Claude API has a Set Workspace Rate Limits endpoint for this, part of the beta organization API:

```
POST /v1/organizations/workspaces/{workspace_id}/rate_limits/{rate_limit_id}
```

It sets or clears rate-limit overrides for one rate-limit group in a workspace. An override is a workspace-specific value for a limit. Priya can give staging a lower number now and clear it later through the same endpoint. Each call targets a single group, so capping two groups takes two requests. The new values take effect within about an hour.